Writing a setup guide for new hires, an engineering lead wants to give one default instruction for getting Rust code intelligence ready in Claude Code. Several installation routes exist, and she would rather pick the one that the plugin's own documentation prefers.

The plugin is rust-analyzer-lsp, Anthropic's Rust language server plugin for Claude Code in the GitHub repository anthropics/claude-plugins-official. Its README lists several ways to install rust-analyzer and marks just one of them as recommended, the route via rustup:

```bash
rustup component add rust-analyzer
```

This command adds rust-analyzer as a rustup component. The lead puts it at the top of her guide. The README's other routes, which are Homebrew on macOS, Linux package managers and a manual download, can go underneath as alternatives.